**Decision Guide: GoDaddy Plugin Tools for Existing Customers**

Someone who is already a GoDaddy customer can use the GoDaddy plugin for Claude to manage an existing storefront or to set up new mailboxes. This guide sorts the plugin's tools by the kind of task that their names indicate.

**Is the task about email?** The mailbox tools are `check_mailbox_eligibility` and `create_mailbox`.

**Does it involve a cart?** Carts have three tools of their own: `create_cart`, `get_cart` and `update_cart`.

**Does the store need something new?** Seven tools create store items. For products, there are `create_store_product` and `create_store_products`. For variants, there are `create_store_variant`, `create_store_variants` and `create_store_variant_price`. The remaining two are `create_store_collection` and `create_store_location`.

**Is something being added to the catalog's items?** Four tools begin with `add_store_`. Two of them name both products and collections: `add_store_collection_products` and `add_store_product_to_collections`. Product media has `add_store_product_media`, and variant attribute values have `add_store_variant_attribute_values`.

**Is the task about stock?** The two inventory tools are `adjust_store_inventory` and `commit_store_inventory`.

**Should an item be archived?** Four archiving tools are available. `archive_store_collection` names a collection, `archive_store_product` names a product, and `archive_store_variant` and `archive_store_variants` name variants in the singular and the plural.